**Empty first, filled in later: how a streamed Claude message takes shape**

A streamed response from the Claude Messages API opens with placeholders and supplies the values afterward. The pattern appears at the message level and again at the block level.

The opening `message_start` event describes the message before it has content. Its `id` and `model` are already known, as are `"type": "message"` and `"role": "assistant"`. Its `content` is `[]`, and both `stop_reason` and `stop_sequence` are `null`.

Each content block then begins with a `content_block_start` event holding an empty version of that block:

| Block type | Starting value |
|---|---|
| `text` | `{"type": "text", "text": ""}` |
| `thinking` | `{"type": "thinking", "thinking": "", "signature": ""}` |
| `tool_use` | `id` and `name` populated, `"input": {}` |

The `content_block_delta` events that follow fill the block named by their `index`. For a tool call, each delta carries a slice of JSON text:

```json
{"type":"content_block_delta","index":1,"delta":{"type":"input_json_delta","partial_json":" Francisc"}}
```

This slice stops in the middle of a city name, and another slice in the same block may be an empty string. Only the ordered concatenation is meaningful:

```python
import json

pieces = ["", "{\"location\":", " \"San", " Francisc", "o,", " CA\"}"]
print(json.loads("".join(pieces)))  # {'location': 'San Francisco, CA'}
```

The stop reason that began as `null` gets its value near the end, in `message_delta`. For a tool call the event looks like this:

```json
{"type":"message_delta","delta":{"stop_reason":"tool_use","stop_sequence":null},"usage":{"output_tokens":89}}
```

Read `stop_reason` from inside `delta`. Read `usage` one level up, where it stands beside `delta` rather than within it.